The opening lines of an agent's answer are missing from a real-estate listing writer's progress panel. Its Ruby code submits the request and only then begins listening, so the early activity never shows up.

A Claude Managed Agents session offers a live feed over server-sent events (SSE), and that feed carries only events that occur after it opens. The fix is a matter of order: call `client.beta.sessions.events.stream_events(session.id)` first, send the `user.message` second, and iterate with `stream.each`.

```ruby
stream = client.beta.sessions.events.stream_events(session.id)

client.beta.sessions.events.send_(
  session.id,
  events: [{
    type: "user.message",
    content: [{type: "text", text: "Draft the listing for 12 Elm Street"}]
  }]
)

stream.each { |event| puts event.type }
```

These methods sit under `client.beta` in the Ruby SDK. Anything that happened before `stream_events` was called is available from `client.beta.sessions.events.list(session.id)` instead.